**File conflicts between Claude Code instances**

File conflicts are the main problem when several Claude Code instances run in parallel in the same project. Two instances may try to modify one file at the same moment, and neither is aware of what the other is doing. The code that results can be conflicting or invalid. For example, an instance adding logging and an instance investigating a failing test could both edit the same file. A separate workspace for each instance prevents this.